A car-rental company's assistant answers "What time do you close?" and also works out disputed mileage charges. Simple replies feel slow and cost more than they should, so the developer is sketching a router that would juggle several Claude models.

Effort solves this with one model. It controls how many tokens Claude spends on a response, a token being a word or part of one, and so trades depth for speed and cost. It also changes how readily and how deeply Claude thinks before answering. The developer lowers effort for routine requests that cost too much or take too long, and raises it when answers to disputes come back shallow. All thinking is billed as output tokens whether or not it is shown. Lower effort also helps when long thinking uses up `max_tokens` before the answer starts. In Managed Agents, effort is set on the agent's model.